`disableDeepLinkRegistration` is the Claude Code setting that prevents registration of the deep link handler entirely. Set it to `"disable"` in `settings.json`:

```json
{
  "disableDeepLinkRegistration": "disable"
}
```

To enforce the choice across an organization so that users cannot re-enable registration, put the setting in managed settings instead. Its scope is limited to `claude-cli://` links, the URLs that open a Claude Code terminal session.